"Other content" is the phrase to decode in the Claude Messages API error `` `tool_result` blocks must come before other content ``. It covers text blocks, and it covers image blocks as well. Either kind, placed ahead of an async tool's late result, produces this 400 error. A late result is a `tool_result` that follows an earlier running result (`status: "running"`) of the same call. A one-line caption triggers the error as surely as a screenshot does.